# Checklist: four searches to run on a printed workflow

With dynamic workflows in Claude Managed Agents (beta), the agent writes a workflow, and a run carries it out in phases using threads, each an agent with its own context. The API returns the workflow on no stream or endpoint. You get it by asking the agent to print it, which is a paid turn and yields the agent's own copy, not a record. With the text in hand, check these points.

1. **Lists that feed a phase.** Find every phase that depends on a list and ask whether that list can be empty.
2. **Verdict words.** Look up "passed", "confirmed" and similar terms in the prompts that the workflow writes for its agents, and read how each one is defined.
3. **Returned values.** Trace each value a phase returns to the later phase that uses or checks it. A value with no such phase is a flaw.
4. **Independence.** All of a run's threads work in the session's one container with the same files. Agents that are meant to reach separate judgments can open each other's output unless their prompts keep them away from it, so read those prompts for that restriction.

When a rule has to reach all of the workflow's agents, have the system prompt of the agent that writes the workflow say so explicitly:

```text
Do not read files written by other reviewers. State this to every agent word for word.
```

Then search the workflow for "Do not read files written by other reviewers" to see whether the rule was passed on.